**Q: We already offer zero data retention to some of our end customers and are setting up user profiles on Claude Platform on AWS. Where do we agree to the terms? Is it different on Claude Models on Google Cloud (Anthropic managed)?**

The place is the Verification Portal on both platforms. To offer zero data retention (ZDR) to end customers on Claude Platform on AWS or on Claude Models on Google Cloud (Anthropic managed), you accept the **Platform Zero Data Retention terms** in that portal. Check the name of the Google offering you use, because Claude Models on Google Cloud (Google managed) is a separate platform with its own setup, which involves linking Google Cloud projects.